Moving to Claude Sonnet 4.6 or to Claude Opus 4.8 was the migration advice in a deprecation announcement dated April 14, 2026. The first recommendation applied to code that called Claude Sonnet 4, whose ID is `claude-sonnet-4-20250514`. The second applied to code that called Claude Opus 4, whose ID is `claude-opus-4-20250514`. Developers had about two months to switch, because the two older models were scheduled to retire on the Claude API on June 15, 2026.